**Questions about keys and access for the Claude Enterprise Admin API**

*Can any admin create a key for managing spend limits?*
No. Admin API keys for a Claude Enterprise organization are created only by the Primary Owner of the parent organization, in the Keys section under Organization settings > API, by naming the key and choosing scopes (its permissions). The Claude Enterprise Admin API is in public beta and limited to Enterprise plans with usage credits enabled.

*Can I view the secret again later?*
The full secret, which starts with `sk-ant-api01-`, is shown a single time, so it should go straight into a secrets manager.

*Do the spend limit endpoints give me cost reports?*
Reporting of usage and cost per user or by time bucket is the job of the Analytics API. For tracking spend by cost code, the Admin API can set project tags, which are in beta.

*Does that mean two keys?*
One key is enough. Scopes from different APIs can sit together, such as `read:analytics` and `read:spend_limits`.

*How do key problems show up in responses?*
Three statuses point at the key. Leaving out the `x-api-key` header gives 401 `authentication_error`. A key without the needed `read:spend_limits` or `write:spend_limits` scope gives 403 `permission_error`. An unknown, expired or revoked key gives 404 `not_found_error`, the same status as a missing resource.

*What do the remaining statuses mean?*
A 400 `invalid_request_error` covers invalid input, an unsupported parameter value, a page cursor that doesn't match the current parameters, or a precondition that isn't met. A 429 `rate_limit_error` means the rate limit was exceeded, and a 500 `api_error` is an internal error.